A developer at an online learning company is writing a nightly job that reads how Claude is configured across Slack and changes nothing. He is deciding which credential to give it and how much permission that credential needs.

Auditing Claude Tag settings through the Claude Tag API (beta, Claude Enterprise organizations only) uses an Enterprise Admin API key, and an audit needs only the `read:claude_tag` scope. He puts the key in the `ANTHROPIC_API_KEY` environment variable, so the Python client below is created with no arguments:

```python
client = anthropic.Anthropic()

channel = client.beta.organization.claude_tag.slack_channels.retrieve(
    "slch_011CZkZmRt4vNq8sHbYw2KdX",
    include_inherited=True,
)
```

The `slch_` value is the channel's ID in the Claude Tag API. The same scope covers the other audit steps, such as listing workspaces, channels and the places where access is attached.